**Suggestion-to-line matching in the document-critique template**

The document-critique template in Anthropic's playground plugin links suggestions to document lines by parsing each suggestion's `lineRef` string, such as "Line 3". The regex `/Line[s]?\s*(\d+)/` captures the first line number. Matching is fuzzy, so any line within two lines of that number counts.

```javascript
const suggestion = state.suggestions.find(s => {
  const match = s.lineRef.match(/Line[s]?\s*(\d+)/);
  if (match) {
    const targetLine = parseInt(match[1]);
    return Math.abs(targetLine - lineNum) <= 2; // fuzzy match nearby lines
  }
  return false;
});
```